Two partners at a garden center disagree about their ad for an assistant manager. One wrote a 250-word version, the other a 950-word version, and each thinks theirs is the right size. By the numbers in the Job Post Structure Guide, a reference file in the job-post-builder skill of Anthropic's Small Business plugin, both miss. The guide calls 400–700 words the sweet spot for a job post. It says a post under 300 words feels thin and one over 900 words loses candidates. The short draft falls below the lower mark and the long draft runs past the upper one. The partners would need to add at least 150 words to the first or cut at least 250 from the second to land in the recommended 400–700 range.